**How Anthropic lists `temperature`, `top_p` and `top_k`**

`temperature`, `top_p` and `top_k` occupy a single entry among Anthropic's API parameter deprecations for the Claude API.

| Field | Value |
| --- | --- |
| Status | Removed in API version `2026-10-21` |
| Behavior on that version | 400 error |
| Behavior on earlier versions | 400 error for a non-default value on Claude 4.7 and later models and Claude Mythos Preview |
| Replacement | Omit them and guide model behavior with prompting |

Nothing in the entry treats one parameter differently from the other two.